Sofia coordinates volunteers at a food bank. Her list of standard answers for the #volunteer-questions Slack channel is about ten lines: parking, shift swaps, and whom to ask about deliveries. No document app is linked to the channel, and she has been pasting the list into threads whenever Claude needs it.

Claude Tag has a proper place for it. To have Claude answer from a runbook, which is a team's collection of settled answers, put the standing guidance in the **Channel instructions** field on the channel's Configure page. The field needs no connection to any app, and a short runbook can go in it whole, so Sofia pastes in all ten lines and saves.

The instruction reaches every new session in the channel. A thread already underway keeps the instructions it started with, so she checks the result in a fresh thread.